**What triggers a codeless 409 in the Claude Tag API, and what do I do with it?**

The trigger is an overlap in time: while your request was running, something else changed or removed the same resource. Read the resource again, and if your change is still needed given what you see, send it again. A `409` that does include `error.details.error_code` is different, and you should look that code up.

Note how narrow the window is. Suppose you read a channel, a colleague's change completes, and then you write. The Claude Tag API (beta) returns no `409` in that sequence, because the other change finished before your write began. The status won't warn you that your earlier read was out of date.